**Q: I heard Code Mode was coming to Claude Desktop's Code tab. Does it switch on for everyone, and how do I keep it off for my organization?**

It doesn't switch on for everyone. A Claude Desktop notice dated 2026-12-02 announced that the experimental Code Mode was coming to the Code tab and would stay off for anyone who doesn't turn it on. To keep it off organization-wide, administrators were told to deploy the fitting setting before computers updated:

- **Claude account sign-ins:** set `CLAUDE_CODE_EXPERIMENTAL_CODE_MODE` to `0` in the Claude Code managed settings you already have. This also turns Code Mode off in the terminal.
- **Third-party provider deployments:** add `REPL` to `disabledBuiltinTools`.

Organizations with both setups needed both settings.